**Can `budget_tokens` and `max_tokens` be the same number? I'd rather keep one constant.**

Normally no. With manual extended thinking on the Claude API (`type: enabled`), `budget_tokens` has to be less than `max_tokens`, because the gap leaves room for the response itself. A Python SDK request to Claude Sonnet 4.6 might pass:

```python
model="claude-sonnet-4-6",
max_tokens=16000,
thinking={"type": "enabled", "budget_tokens": 10000},
```

Here the thinking target sits below the overall limit. The one exception is interleaved thinking: when you use it, the less-than rule doesn't apply. All of this concerns models that still accept the manual mode, since Claude 4.7 and later models answer `type: enabled` with a 400 error.